An equipment rental company keeps its machine manuals as PDF files on a server. A Go developer there wants Claude to write a short summary of each manual for the shop counter staff. He already has the file contents in a byte slice called `pdfBytes` and needs to get them into a request.

With the Anthropic Go SDK, a local PDF goes to the Claude API as base64 text inside a document block. He encodes the bytes with the standard encoder, puts the string in `anthropic.Base64PDFSourceParam`, and wraps that with `anthropic.NewDocumentBlock`. The instruction travels as a text block in the same user message.

```go
b64 := base64.StdEncoding.EncodeToString(pdfBytes)

msg := anthropic.NewUserMessage(
    anthropic.NewDocumentBlock(anthropic.Base64PDFSourceParam{Data: b64}),
    anthropic.NewTextBlock("Summarize this document"),
)
```

Only `Data` needs a value, because the SDK sets `MediaType` and `Type` itself. The `msg` value then goes into the `Messages` slice of `anthropic.MessageNewParams`.